The `journal-entry-prep` skill in Anthropic's Finance & Accounting plugin sends two entry types to "Controller or above" in its typical approval matrix, a table that pairs entry types with approvers. One row is top-side or consolidation entries, and the other is out-of-period adjustments. Both rows list the amount threshold as "Any amount", so the size of the entry does not change who approves it.